Brewers at a craft brewery ask their assistant to "check how the batch is fermenting." The right tool exists, named `sg_read` and described as "Returns SG value," but it never turns up when Claude looks through the hidden catalog.

The tool search tool in the Messages API searches tool names, descriptions, argument names and argument descriptions, so wording decides what gets found. Names and descriptions should be clear and descriptive, and descriptions should contain keywords that match how users describe their tasks.

```json
{
  "name": "read_fermentation_gravity",
  "description": "Check how a batch is fermenting by reading its specific gravity",
  "input_schema": { "type": "object" },
  "defer_loading": true
}
```

To catch similar gaps, the developer monitors which tools Claude discovers by logging the `tool_name` values in each result's `tool_references`. A tool that users need but that never shows up there has a description to refine.